Kenji staffs the help desk at a company on a Claude Enterprise plan. The morning after an Owner switched off Artifacts in Organization settings > Artifacts, he gets puzzling tickets: some shared links from Claude still open, while others are dead.

The pattern follows how the Artifacts setting works on Team and Enterprise plans. Turning it off blocks the organization's artifacts and the links shared to them until the setting is back on, but a few things are exempt. Legacy artifacts and live artifacts keep working. Links already shared to them keep working too, as do links already shared to chat files or Cowork files.

The exemption has a limit. If someone republished one of those items as an artifact and shared that link, the link stops working. Kenji should therefore ask each reporter whether the dead link came from such a republished copy.